**Q: Pushed a commit and the check now says "Code review skipped — no new changes". Is something broken?**

Nothing is broken. When the **Claude Code Review** check run carries the title **Code review skipped — no new changes** after a push, Code Review (the managed service in which Claude reviews GitHub pull requests) held on to the result of an earlier review instead of starting another.

The title also tells you that no Important finding from that earlier review is still open. Important is the severity for bugs that should be fixed before merging. With none of those outstanding, you don't need a new review. Should you want one regardless, comment `@claude review` or click **Re-run** on the check run.